If Slack users receive "Claude Tag has been turned off for your Claude organization…" where they expected an answer from Claude, a switch in the Claude admin settings is off. An Owner fixes it by going to `claude.ai/admin-settings/claude-tag` and turning it on. The control to look for there is labeled **Enable Claude Tag in Slack**.